**I've used data feeds before that lag earnings by days, and I never knew where the numbers came from. I assume Fiscal.ai on Claude is the same story?**

Not according to its Claude marketplace listing. Fiscal.ai states there that it delivers fundamental metrics and ratios minutes after earnings are reported, rather than after a long delay. On the question of provenance, the listing says every figure is verifiable through direct links to the source filing, meaning the company document the number was drawn from. So if a ratio shows up in your Claude conversation via Fiscal.ai, the listing's claim is that you can follow a link back to the filing and check it. Both the timing and the traceability are claims made in Fiscal.ai's listing.